A dream's `model` value must come from a limited list, since that model runs the dreaming pipeline in Claude Managed Agents (memory curation, research preview on the Claude API). By family, the supported IDs are:

- Opus: claude-opus-5-6, claude-opus-5-5, claude-opus-5, claude-opus-4-8, claude-opus-4-7
- Sonnet: claude-sonnet-5-6, claude-sonnet-5-5, claude-sonnet-5, claude-sonnet-4-6
- Fable: claude-fable-5-2, claude-fable-5-1, claude-fable-5
- Haiku: claude-haiku-5-5

Models outside this list are not supported for dreams.